**Bash tool: a persistent session**

The Claude API bash tool (`bash_20250124`) works against a persistent bash session. The developer's application, which executes the commands Claude requests, keeps a single bash process alive across tool calls. State therefore carries over between commands. Three things in particular are still there when the next command runs: the working directory, the environment variables, and any files that an earlier command created. A script written to disk by one tool call can be executed by the following one.